**Context management and agent skills in the Go SDK**

Context management features reached the Anthropic Go SDK (`anthropic-sdk-go`) in version 1.13.0 on 2025-09-29. About a month later, version 1.15.0 (2025-10-28) added support for agent skills, and the next day version 1.16.0 (2025-10-29) extended context management with the ability to clear thinking. The Skills API was later declared generally available in version 1.65.0 (2026-08-19).